Modern Web Guidance, a Claude marketplace plugin that gives coding agents current web platform expertise, cites evaluation results in its listing. According to those results, agents reached roughly 50–57% accuracy when working without the guidance and 78–88% when working with it. The figures are the listing's own claim, and both are reported as ranges.